An operations manager has an assistant agent that drafts routine work, but it makes the same mistakes every week, and her corrections vanish when each session ends. She wonders whether this is a limit of her particular task.

Michael Segner's article "How Warp builds self-improving agents on Claude" argues that it is not. The article claims that any agent, no matter what its task, gets better over time when a feedback loop is built into it from the start. That loop captures signals from human feedback and turns them into updates to skills, the files that hold the agent's working knowledge outside the prompt. According to the article, this expands agents from one-off helpers into capable systems that compound across an organization. Warp's version uses a base skill for the task and an improver skill that proposes edits for a human to merge.